**Selecting an output style from TypeScript agent code**

A TypeScript agent on the Claude Agent SDK picks its output style (saved instructions for Claude's role, tone, and format) through the `settings` option of `query()`. That option either refers to a settings file containing the choice or holds an inline object:

```typescript
const options = { settings: { outputStyle: "Explanatory" } };
```

The nesting matters. `Options` has no top-level field for the style, so the key `outputStyle` belongs one level down, within `settings` or the file it points to.